A model's thinking retention default on the Claude API takes one of two forms. Either the model keeps thinking from all earlier turns, or it keeps only the turn in progress. The default applies to the thinking blocks that the application sends back, and the developer doesn't need to remove any blocks by hand. Thinking block clearing changes the default in either direction, and clearing covers progress updates too.